# Reference card: four values behind a self-hosted Claude Managed Agents session

A self-hosted Claude Managed Agents server offers the Managed Agents API from your own infrastructure. Four values get a client from nothing to a session. Two connect the client, and two describe the session.

| Value | Where it goes | Where it comes from |
| --- | --- | --- |
| Server address | `ANTHROPIC_BASE_URL` | `http://127.0.0.1:8400` on the quickstart stack |
| Server API key | `ANTHROPIC_API_KEY` | `CMA_SERVER__API_KEY` in the quickstart stack's `.env` file |
| Agent ID | `agent` | An agent created with the client pointed at your server |
| Environment ID | `environment_id` | The output of `ant beta:environments list` |

**Address.** A Kubernetes deployment uses the same two variables, and its port-forward has to stay running.

**Key.** This credential belongs to the server. A Claude API key is not what the server authenticates with. On the quickstart stack, run this from the directory that holds `.env`:

```bash
export ANTHROPIC_BASE_URL=http://127.0.0.1:8400
export ANTHROPIC_API_KEY=$(grep '^CMA_SERVER__API_KEY=' .env | cut -d= -f2)
```

**Environment.** The install creates one for you. Its name is `compose-sandbox` on the quickstart stack and `default` with the Helm charts. The session call takes the ID, and the list command prints it beside the name. With workers of your own, use the ID that the admin CLI printed.

**Both IDs together.** With the Python SDK, using example IDs that you replace:

```python
from anthropic import Anthropic

client = Anthropic()
session = client.beta.sessions.create(
    agent="agent_011CYm1BLqPXpQRk5khsSXrs",
    environment_id="env_01595EKxaaTTGwwY3kyXdtbs",
)
print(session.id)
```

The printed session ID begins with `sesn_`.